A shareable scrimba.com link is where the narrated slideshow ends up when a user asks their agent for an explanation through Scrimba's Claude marketplace plugin. Scrimba's listing says the slideshow is "Built live with animations, diagrams, maths, and code". The plugin that produces these slideshows and links is called Explain by Scrimba.